**Q: What checks get run on the deal flow slide before the S&P Global funding-digest skill calls it finished?**

The QA step of this skill, from the anthropics/financial-services repository, has four parts. Content QA runs `python -m markitdown deal-flow-digest.pptx` to verify text, numbers, company names, valuation figures and deal links. Visual QA converts the slide to PDF and then to an image:

```bash
python /mnt/skills/public/pptx/scripts/office/soffice.py --headless --convert-to pdf deal-flow-digest.pptx
pdftoppm -jpeg -r 200 deal-flow-digest.pdf slide
```

The image is inspected for overlapping elements, text overflow, alignment issues, low-contrast text, logo sizing problems and visible deal link text. Link QA confirms that the Capital IQ URLs in the table are correctly formatted with the right transaction IDs. Finally, Claude must complete at least one fix-and-verify cycle before declaring the slide done.